`connect-token` is the key inside the `tunnel-connect` Secret that holds the connect token for a Claude Enterprise MCP tunnel on Kubernetes. The Secret lives in a dedicated namespace. The commands below, run in bash or zsh, create both and prompt you to paste the token. Success looks like `secret/tunnel-connect created`.

```bash
kubectl create namespace mcp-tunnel
(
  printf 'Connect token: '; read -rs TOKEN; echo
  [ -n "$TOKEN" ] && printf %s "$TOKEN" |
    kubectl -n mcp-tunnel create secret generic tunnel-connect \
      --from-file=connect-token=/dev/stdin
)
```